**A trace of one large transcript read, request by request (Compliance API)**

The following illustrative trace follows an exporter through one very large local session in Claude Platform's Compliance API. Local sessions run on users' machines. Every request goes to `GET /v1/compliance/apps/sessions/local/{session_id}/messages`, and a "walk" means one pass through the session's pages.

| Step | Parameters | Result |
| --- | --- | --- |
| 1 | `order=desc` | Success; messages stored |
| 2 | `order=desc`, `page` from step 1 | Success; messages stored |
| 3 | `order=desc`, `page` from step 2 | 400 `invalid_request_error` |
| 4 | neither `order` nor `page` | Success |
| 5 onward | `page` set to the last `next_page` | Success until `next_page` is `null` |

At step 3, the message opens with "This page of the session's transcript is too large to read, and retrying will not help." and goes on to suggest reading oldest first. The error code is `transcript_page_read_limit_exceeded`. The exporter does not repeat step 3, and it leaves `limit` alone, because shrinking it does not reliably avoid the error.

Step 4 starts a fresh walk from the oldest message. Sending `order=asc` would have been equally valid, but the `page` parameter must be absent. Before this step, the exporter raises its client request timeout to at least 5 minutes and keeps that setting for the whole walk.

Toward the end, the new walk reaches messages that steps 1 and 2 already saved. A message has the same `id` in both directions, so the exporter skips any `id` it has stored. If one of the oldest-first requests had returned the same error code, that request would not have been resent either.